Pointing to Wyoming Medicaid policy for a single service means using a `#page=` chapter anchor, because the state packs its manuals into just three large PDFs. One covers CMS-1500 claims, one Institutional and one Dental, and each carries a filename that is versioned by quarter. They are hosted on the portal of the fiscal agent, Acentra. The fraud-detection skill in Anthropic's `anthropics/healthcare` repository captures this layout in its `STATES.md` scrape checklist.